**Q: End date rules for project usage ranges?**

On Get Chat Project Usage (`GET /v1/organizations/analytics/apps/chat/projects`, a Claude API endpoint for Claude Enterprise organizations, `read:analytics` key required), `ending_date` closes the range that `starting_date` opens. It is a UTC date in YYYY-MM-DD format and is exclusive, so the named day is left out. It is valid only alongside `starting_date`.

Two ceilings apply: no later than today, and no more than 366 days past `starting_date`. Leave it out and today is used. That default is fixed at the moment the first page is served, and later pages of the same pagination sequence keep the same value, even if the UTC date rolls over while you are paging.